**Three Okta URLs, and which ones can anchor a Claude API federation issuer**

A federation issuer is the Anthropic resource that records which identity provider to trust for Workload Identity Federation. For Okta, its `issuer_url` is the URL of a custom authorization server, the same string that Okta writes into the `iss` claim of a service app's access token. Compare these candidates:

| Okta server | How to recognize it | Usable? |
|---|---|---|
| Custom authorization server | Issuer `https://<your-domain>.okta.com/oauth2/<auth-server-id>` | Yes |
| Built-in default server | Path `/oauth2/default` | Yes, it counts as custom |
| Org authorization server | Token endpoint `/oauth2/v1/token`, no server ID in the path | No |

The third row fails for a cryptographic reason. Okta does not publish signing keys for tokens that the org authorization server issues directly, which leaves an outside party such as Anthropic unable to validate them.

The first two rows carry a prerequisite: custom authorization servers require API Access Management, so that feature has to be enabled in the Okta organization before federation can be set up.

With a usable server chosen, register it in discovery mode:

```json
{
  "name": "okta-prod",
  "issuer_url": "https://acme.okta.com/oauth2/aus1a2b3c4d5e6f7g8h9",
  "jwks": { "type": "discovery" }
}
```

Here `aus1a2b3c4d5e6f7g8h9` is the authorization server ID. The `jwks` setting tells Anthropic to locate the key set itself. It reads Okta's `.well-known/openid-configuration` discovery document, takes the `jwks_uri` advertised there, and fetches the JWKS (JSON Web Key Set) from that address.